**Q: I was reading the sample `auth_system.py` in the appendix of Anthropic's guide "Scaling agentic coding across your organization". It imports `smtplib`, so I assume the password reset flow really sends emails?**

It doesn't. The file imports `smtplib` and `MIMEText`, and `request_password_reset` does call `_send_reset_email`, but that method is only a placeholder whose body is `pass`:

```python
def _send_reset_email(self, email: str, reset_token: str):
    """Send password reset email"""
    # In production, implement actual email sending
    # For now, this is a placeholder
    pass
```

As the comment says, actual email sending is left to be implemented in production. The sample generates a reset token and returns "Reset instructions sent", yet no message is delivered to the user.